**Q: I only have five connectors in Claude and I use all of them all the time. One of them really has to work in every chat, no exceptions. Which tool access mode fits?**

Choose **Always available**. It's the recommended mode in two situations, and you match both. The first is having fewer than 10 connectors (connected services) that are all used frequently. The second is needing a specific connector to work every time without fail. Always available loads all your connectors when the conversation starts, so Claude can use any of them immediately. It does use more conversation space upfront. The Tool access selection applies only to the conversation where you make it.